**A finished tool call that must not run**

Scanning a Claude API response for tool calls and executing whatever turns up is unsafe. A call to, say, update a database record can be fully formed and still belong to a response that was refused just afterward. No tool call from a refused response should be run. Completeness of the `tool_use` block settles nothing, so the deciding field is the stop reason: where `"tool_use"` would have appeared, a refused response shows `stop_reason: "refusal"`.